A platform administrator at a university tracks which department owns each agent in a separate spreadsheet, and the sheet is always out of date. She would like the labels stored on the agents themselves and edited one at a time.

The `metadata` field of an agent in Claude Managed Agents holds such key-value labels, and the beta Update Agent endpoint (`POST /v1/agents/{agent_id}`) treats it as a patch. Setting a key to a string upserts it, meaning that the key is created or overwritten. Setting a key to null deletes it. Omitting the whole field preserves what is stored.

```json
{
  "metadata": {
    "department": "physics",
    "old_owner": null
  }
}
```

This request sets `department` and removes `old_owner`. The stored metadata is limited to 16 keys of up to 64 characters each, with values of up to 512 characters.